**Next edit is ready, but one column bothers me**

*Experienced with evals, newer to hill-climbing Claude agents. Last round's score shifted, yet the share of cases where the agent produced its artifact is identical. The pre-loop probe passed. Can I apply the next change?*

Hold it until you've diagnosed this. The wiring probe you ran before the loop established that the mechanism can work. The per-round engagement rate is its in-loop counterpart and shows whether the mechanism did work in that round.

When the score moves and the engagement rate doesn't, the likely explanation is noise or a harness artifact. Find out which of the two it is first; stacking another change now would build on a movement your last edit probably didn't cause.